Some work in Claude calls for knowledge that persists, instructions tailored by the user, and a place where a team can collaborate. A dedicated workspace meets all three needs at once. In Claude, Anthropic's AI assistant, such workspaces are created with the feature called Projects, which is the one to choose when ongoing work should have a home of its own.